**An empty shell variable after creating an agent**

In this `ant` CLI command for the Claude API's beta agents resource, `id` is mistyped:

```bash
AGENT_ID=$(ant beta:agents create \
  --name "My Agent" \
  --model '{id: claude-opus-5-6}' \
  --transform idd --raw-output)
```

`AGENT_ID` ends up empty because nothing reaches stdout. The command exits with code 1, and stderr receives an error along with the response body. The agent exists anyway, as the request was sent before the path was evaluated. This is how `--transform` behaves when its GJSON path matches nothing in a response body, whether from a single-resource command or a `--format raw` list.